**How two Claude Code plugins can share a skill name**

Two plugins may both contain a skill called `hello`, and Claude Code keeps them apart without either author renaming anything. Each command includes the name of the plugin that supplied it, so the `hello` skill from `my-plugin` is invoked as `/my-plugin:hello`. Agents that come from a plugin are named the same way. The mechanism is the prefix: a plugin's name is placed in front of its skills and agents.